**Q: Can a federation issuer URL use an IP address or an internal hostname?**

That depends on whether Anthropic fetches the URL. In Workload Identity Federation for the Claude API, any issuer or JWKS (public key set) URL that Anthropic fetches must use `https` on port 443, with a public DNS hostname that resolves to public IP addresses. IP literals are not accepted there.

Those constraints cover fetched URLs only. When the JWKS source is `explicit_url` or `inline`, Anthropic compares `issuer_url` as a string, so it may reference an internal hostname. With `explicit_url`, the JWKS endpoint itself is still fetched and must meet the public URL rules.